**Picking between newer Claude models**

A tabletop game designer uses Claude to write dialogue for characters and to check rules for loopholes. His current model is on its way out, several newer ones are on offer, and he has been trying to choose by reading strangers' opinions online.

Anthropic's recommended way to choose a replacement for a deprecated Claude model is direct testing. Users can try different models and run side-by-side comparisons, using the kinds of prompts and conversations that matter most to them.

For the designer, that means gathering a few representative requests, such as a villain's monologue, a confusing combat rule and a longer worldbuilding exchange. He gives the same material to each candidate model and reads the replies next to one another. Doing this soon after the deprecation announcement lets him identify the best alternative before the older model is retired.